A legal-tech team's users upload anything from one contract to several hundred. Small uploads should get a direct review, and large ones should be read in parallel.

A Claude Managed Agents agent (beta, outside Amazon Bedrock) with dynamic workflows does both. A workflow run is a background program running many agents in phases, and the `system` prompt says when to start one. This Python SDK example (1.13.0 or later) uses `claude-opus-5-6` and disables the web tools:

```python
agent = client.beta.agents.create(
    name="Contract Reviewer",
    model="claude-opus-5-6",
    system="You review contracts. When you're asked to review more than a few contracts, start a workflow run that reads them in parallel and combines the findings. Review one or two contracts yourself, without a run.",
    tools=[{"type": "agent_toolset_20260401",
            "default_config": {"permission_policy": {"type": "auto"}},
            "configs": [{"name": n, "enabled": False} for n in ("web_fetch", "web_search")]}],
    multiagent={"type": "multiagent_20261001", "workflows": {"type": "enabled"}},
)
```

The TypeScript SDK uses `await client.beta.agents.create({...})` with the same fields, including `multiagent: { type: "multiagent_20261001", workflows: { type: "enabled" } }`.